**Keys in the Claude Code diff dialog**

The diff dialog, which `/diff` opens above the prompt in Claude Code's classic renderer, responds to these keys:

- **Up and Down** select a file in the list.
- **Enter** opens the selected file's diff, which you scroll with Up and Down, or with PageUp and PageDown.
- **Esc** goes back from a diff to the list, and from the list it closes the dialog.
- **Tab** moves to the `source` picker, where Up and Down choose the `Current` working-tree view or a turn view such as `T1`, and Enter confirms.